A custom sandbox image for a self-hosted Claude Managed Agents server must include four packages: Git 2.38 or later, `curl`, `jq`, and ripgrep. Ripgrep is there because the worker's `grep` tool performs its searches with it. An image that runs on Kubernetes needs a fifth package, an `nc` with support for `-z`, `-w`, and IPv6, because the sandbox's startup checks rely on it.